Every month, a ski resort's developer emails the heads of lodging, rentals and marketing to ask which claude.ai projects are theirs, then adds up each team's share by hand. Each department pays for the work in its own projects.

On Claude Enterprise, a single report replaces the emails. The resort first labels each project with a project tag, which has a tag key, such as `cost_code`, and a value, such as `CC-4410`. A Usage and Cost Analytics API report grouped by project and project tag then returns last month's spend for each project next to its cost code:

```python
group_by=["claude_project_id", "tags.claude_project[cost_code]"]
```

That argument goes to `client.beta.organization.analytics.cost.list` in the Python SDK. These reports are in beta (header `analytics-usage-cost-2026-08-24`) and limited to Claude Enterprise organizations. Usage counts toward the value its project had when the usage occurred, so a tag set today doesn't label last month.